**My instinct is to hold off on a new `axt-verify` until our log really starts using the new leaf format. We also run an in-house verifier. Sensible?**

Reverse the order. Your Access Transparency transparency log (beta) can begin writing a new leaf version at any time after an `axt-verify` release that rebuilds it is published, so install that release as soon as it is out (Go 1.27 or newer):

```bash
go install github.com/anthropics/axt-verify/cmd/axt-verify@latest
```

Being early costs nothing: a newer release also rebuilds earlier leaf versions and verifies your current log as before. The in-house verifier has the same deadline. It needs the new version's fields, plus the rule for which entries to rebuild per event, before the log switches.